# Questions and answers: identifying sessions, sandboxes and threads on Amazon Bedrock

These answers apply to Claude Managed Agents sessions created with the beta endpoint `POST /anthropic/v1/sessions` on Amazon Bedrock.

**How can I give a session a name that people can read?**
Send the optional `title` body parameter. It accepts up to 500 characters.

**Which field identifies the session by ARN?**
Use `resource_arn`. It is the session's own ARN, not the ARN of an IAM role, and its value never changes. Handle null as well, since a session that was created without an ARN returns null here.

**Then what is `environment_id`?**
That ARN identifies the sandbox, which is where the session's built-in tools run.

**How do I tell whether the session's agent can spawn other agents?**
Inspect `agent.multiagent`. A null value means that the agent is single-threaded. Any other value is the resolved orchestration configuration, an object with `type: "coordinator"`. Its `agents` array is the roster: the full agent definitions that the coordinator may spawn as session threads.

**What does a thread's agent object represent?**
A `BetaManagedAgentsBedrockSessionThreadAgent` is the resolved agent definition for a single session thread. It is a snapshot of the agent at the time the thread was created. Its fields include `id`, `name`, `model`, `system`, `skills`, `tools` and `mcp_servers`.

**Which agent version is a thread based on?**
The thread agent's `version` gives the version that the snapshot was taken from.

**Why does the thread agent list no roster?**
The multiagent roster is not repeated in thread agent objects. Read it from the session's `agent`, under `multiagent`.